**Choosing a Claude Model by What You Need**

Developers often describe a Claude model by a quality instead of a version number. On the Claude API, each common description resolves to one exact model ID, and the ID must be copied exactly, because a guessed or constructed ID causes an API error.

*You want the most capable or most powerful model.* Send requests to `claude-fable-5-2`, which is Claude Fable 5.2. A request for "fable" or "fable 5.2" resolves to this ID as well.

*You want Mythos.* The words "mythos" and "mythos 5.2" point to Claude Mythos 5.2, whose ID is `claude-mythos-5-2`. Access is limited to verified organizations. If your organization is not verified, choose `claude-fable-5-2`.

*You want Opus and have no version in mind.* Plain "opus" means Claude Opus 5.6, `claude-opus-5-6`. Asking for "opus 5.6" explicitly gives the same answer.

*You want a balanced model.* Pick Claude Sonnet 5.6, `claude-sonnet-5-6`. It is the model behind an unqualified "sonnet", and it also answers attribute phrasings such as "newest sonnet", "latest sonnet" and "cheapest sonnet".

*You want something fast or cheap.* Claude Haiku 5.5, `claude-haiku-5-5`, is the match. Plain "haiku", "haiku 5.5", "newest haiku" and "latest haiku" all lead there too.

Two phrases are easy to confuse. "Cheap" on its own selects a family and lands on `claude-haiku-5-5`. "Cheapest sonnet" has already fixed the family, so it stays within Sonnet and lands on `claude-sonnet-5-6`.